`skills/triage/references/deploy-rollout.md` is a triage reference in Anthropic's On-Call Kit (GitHub repository anthropics/oncall-kit), a reference implementation for putting Claude in a team's incident channel. The file is a deep worked example that shows what a reference looks like after a quarter of incidents. Everything in it, including incident numbers such as INC-142, is fictional material from the kit's webshop-CI universe, and teams are told to replace it. A team's own reference starts thinner and grows by PR as entries from `lessons.md` graduate into it.